**My agent should lose its search tool and get new directions once drafting starts. Can one tool runner do both?**

Yes, on models that support mid-conversation system messages and tool changes. In the beta tool runner of Anthropic's SDKs, new directions come from taking over the message history and appending a system message after that turn's tool results. Tool changes go through helpers:

| SDK | Add | Remove |
|---|---|---|
| Python, Ruby | `add_tools()` | `remove_tools()` |
| TypeScript, PHP | `addTools()` | `removeTools()` |
| Java | `addTool()` | `removeTool()` |
| C#, Go | `AddTools()` | `RemoveTools()` |

Both helpers require a runner that was created with the `inline-tools-2026-09-15` beta, and a platform that accepts that beta.